On Claude Models on Google Cloud (Google managed), a cURL user has to name the model in the URL and supply `anthropic_version` by hand. Code built on an Anthropic SDK client, such as `AnthropicVertex` in Python, skips that work. The developer passes `model` as an argument and it ends up in the URL, while `anthropic_version` gets the same API version the SDK uses with the Claude API.